`eager_input_streaming` is an optional field on a custom `Tool` in the Claude Messages API, and it takes true, false or null. True makes tool input parameters stream incrementally as they are generated, with types inferred on the fly instead of the full JSON output being buffered. False disables streaming for that tool, even if the fine-grained-tool-streaming beta is active. Null is the default and uses the default behavior based on beta headers.

```json
"eager_input_streaming": true
```